A CI failure that a person reports to the on-call without having seen any alert fire is the scenario of one fictional test fixture in the anthropics/oncall-kit repository. In the made-up thread, a red docs build on main is raised with @ci-oncall, and the responder remarks that "this one didn't match our usual patterns." The messages that follow give a root cause, "docs build broken by markdown lint version", a fix, "pinned linter", a resolution and a closing note for next time. None of it describes a real incident. The thread is INC-2047, stored at `test-fixtures/corpus/threads/INC-2047.md`.